**`The Claude Code program for this computer ... could not be found` (VS Code extension)**

This error comes from the Claude Code VS Code extension. It reports that the extension searched for the copy of Claude Code bundled inside it and found none built for your computer. The text names the build your machine needs, which here is Linux x64:

```text
The Claude Code program for this computer, the Linux (linux-x64) build, could not be found.
```

Inside a conversation, the same failure can be worded differently, beginning with `Claude Code couldn’t start.` and ending with a suggestion to try reinstalling the extension.